A spreadsheet that somebody at the plant keeps for routings or actuals counts as a complete input in Claude for Manufacturing. For setup and run hours on each closed production work order and operation, known as operation actuals, the connector routes are Infor M3 work order operations and, where licensed, NetSuite closed work orders. An export or Excel sheet is used when neither applies. Anthropic's `data-consolidate` skill sets out these options.